**What Standard and Premium seats include**

Standard and Premium are the two seat types on legacy seat-based Claude Enterprise plans. A Standard seat includes core Enterprise features and usage limits. A Premium seat includes everything in Standard, plus higher usage limits. Both types are limited to organizations that were provisioned with them before the transition to usage-based billing, and neither is available for new Enterprise contracts.